Before his team adopts the Claude Code CLI inside VS Code, an engineering lead named Farid wants a short list of what the model can do through the editor connection and which of those actions change anything.

The connection is the `ide` MCP server, run locally by the Claude Code VS Code extension. Only two of its tools are visible to the model, because the CLI filters out the rest before the tool list reaches Claude.

The first, `mcp__ide__getDiagnostics`, is read-only. It returns language-server diagnostics, meaning the errors and warnings in VS Code's Problems panel, and it can be scoped to one file. The second, `mcp__ide__executeCode`, is not read-only. It runs Python code in the active Jupyter notebook's kernel, and the user confirms each run. Those are the names that hooks see, so Farid writes them into his list exactly.